"Marker discipline" in `/deposition-prep`, a skill in the litigation-legal plugin of Anthropic's claude-for-legal repository, defines three inline markers for use while a deposition outline is built and reviewed. The first flags any fact not confirmed against the record. The second flags any legal point (rule, deadline, scope-of-questioning limit) not confirmed against current authority. The third flags a pending record or authority cite.

```markdown
[VERIFY: factual assertion]
[UNCERTAIN: legal proposition]
[CITE NEEDED: specific cite]
```